**Decision guide: what Claude does when a migration loop hits an obstacle**

The CLAUDE.md of Anthropic's Claude Code Migration Kit, a kit for language migrations with Claude Code, prescribes a response for each common obstacle.

**A command is denied.** `templates/settings.json` denies expensive commands inside loops: mutating version control, the compiler and long-running test commands. A block means the design is working, so Claude flags it and does not route around it. One exception exists. A cheap typecheck (tsc, go vet) may be promoted into the loop per README Step 4, and that swap happens only by editing settings.json at a gate, the sign-off point where a phase ends.

**The platform blocks the edit to settings.json.** Self-modification protection is not an error to work around. The human makes the edit manually or serves as build daemon per prompts/05. Routing around a live deny is forbidden whichever layer enforces it. The file records that Run 3's agent was blocked at exactly this point and correctly escalated.

**Neither the rulebook nor the gap inventory answers a question.** Claude translates to the most conservative representation the target language offers, leaves a greppable TODO marker and keeps moving.

**A test fails on the new code.** Claude runs it on the old code before classifying it. If it fails there too, the failure is inherited. Skipping, deleting or weakening a test to shrink a queue is forbidden, and slow-but-passing tests go in a ledger, not a commit.

**The same failure keeps returning.** Fixing one instance is fine. After seeing it twice more, Claude stops fixing instances, writes up which rule produced the failure, queues the rulebook amendment and proposes regenerating the slice that rule touched.